**The connector toggle in a Claude chat**

Each connector has a toggle that turns it on or off from within a Claude conversation. Click the **+** button in the chat interface, find the connector under **Connectors** or **Plugins**, and switch its toggle. The choice carries forward: outside a project, a connector you turn off is also off in your new chats until you turn it back on.